Biomni's developers selected Claude after an extensive evaluation of AI models. Huang, of the Biomni team, summarized the result in Anthropic's customer case study: "Claude demonstrated the best performance across our benchmarks, particularly in scientific and biological knowledge, coding ability, and agentic workflows." Biomni is an AI agent for biomedical research built by Stanford researchers. The case study does not say which Claude version was evaluated.